`PushNotification` is the Claude Code tool that sends the user a proactive push notification. The TypeScript Agent SDK types its input like this:

```typescript
type PushNotificationInput = {
  message: string;
  status?: "proactive";
};
```

Keep `message` under 200 characters, since mobile operating systems truncate anything longer. Delivery runs through Anthropic-hosted infrastructure, which isn't accessible from Amazon Bedrock, Claude Platform on AWS, Google Cloud's Agent Platform or Microsoft Foundry.